**Q: Claude Desktop's connection test to Claude Platform on AWS gives me a 403, and a coworker saw a message about "outbound web identity federation" being disabled. I don't know what that is. Are these the same problem?**

They share the same checklist. Outbound web identity federation is a prerequisite for using Claude Desktop on 3P with Claude Platform on AWS, and it's turned on once for your AWS account.

Whether the test returns HTTP 403 or reports that federation is disabled, verify two things. First, confirm that federation is turned on for the AWS account. Second, confirm that the IAM principal making the connection has the permissions that this provider's IAM policies require. Then click **Test connection** again.